# Design note: weekday call briefs as a Claude scheduled task

**Purpose.** A scheduled task has Claude run recurring work, such as morning call briefs or a weekly pipeline summary. This one runs on weekdays at 7:30 AM.

**Instruction.**

```
Write a brief for each meeting on my calendar today with anyone outside my
company. Say who is attending, how our last email thread ended, and which
opportunities are open in Salesforce, and name the source of each point. Put
the briefs in one doc. Don't send or schedule anything.
```

**Order of work.** Ask for the day's briefs in a chat first. Once they read the way you want, set up the same request as a task.

**Setup.** Describe the task and how often it should run, review what Claude proposes, and click Schedule. If no schedule is proposed, open Scheduled, choose New task, then Create with Claude.

**Approvals.** The task reaches the calendar, email and Salesforce through connectors, which give Claude access to tools your team already uses. If a connector tool needs your approval mid-run, the run may wait for your answer or finish without that tool. Scheduled tasks also have their own approval mode, and a new one may be set to act without asking. Open the task after creating it and check that mode.

**Use.** Every point in the brief names its source. Check a point against that source before you use it on a call.